**My coordinate-based click scripts fall apart whenever the window changes size. Does Anthropic's browser demo do anything about that?**

Yes, through element-based targeting. The custom browser tool in the `browser-use-demo` quickstart (in Anthropic's `claude-quickstarts` repository) has a `ref` parameter, an identifier that points at a page element rather than at a position on screen. The demo's README lists reliability as an advantage over coordinate-based automation: targeting through `ref` works across different screen sizes and layouts, whereas pixel coordinates break when windows resize. The `ref` identifiers are generated by the demo's JavaScript utilities. Coordinate parameters remain available in the tool as another way to target elements, but the README's reliability claim is made for `ref` targeting.